`putHeader("anthropic-workspace-id", "wrkspc_...")` on the `AnthropicOkHttpClient` builder tells the Claude API which workspace an Anthropic Java SDK client is working in. It applies when the API key is not scoped to one workspace. The builder's `.fromEnv()` step still resolves credentials from the environment, and the header value is the workspace id, shown here with its `wrkspc_` prefix.

```java
AnthropicClient client = AnthropicOkHttpClient.builder()
    .fromEnv()
    .putHeader("anthropic-workspace-id", "wrkspc_...")
    .build();
```